The `tools` list inside a `url_sources` filter of the Claude API's web fetch tool contains `tool_reference` objects like the one below. Every name has to match an entry in the request's `tools` array, a client tool for `client_tool_results` or a server tool for `server_tool_results`, or the request fails with an error. A tool added to the request later counts as a URL source under `"except"` but not under `"only"`.

```json
{ "type": "tool_reference", "name": "run_code" }
```